`session_created` is the `CLAUDE_RUNNER_SPAWN_REASON` value for the first spawn request of a new session in a Claude Code self-hosted environment, a public beta on Team and Enterprise plans. It calls for no investigation. It is not a dependable marker of a session's first request, however: if a fixed-fleet or standby runner held the session earlier, the first request that the `spawn-runner` hook sees can carry `runner_lost` instead. The orchestrator, which runs that hook to start on-demand runners, supplies the variable from Claude Code v2.1.318.